Content sets are how Omega Point, an investment intelligence platform with a connector for Claude, lets users bring their own signals. A content set can host proprietary quant scores, per-security exposures or custom classifications. Omega Point says the purpose is that a whole team "analyzes from one shared source of truth," with this data sitting alongside Omega Point's partner data ecosystem.